Consider two colleagues who work with files on Claude Models on Google Cloud (Anthropic managed). One browses with `GET /v1/files`, inspects a file with `GET /v1/files/{file_id}` and downloads it from the `/content` route. Any predefined IAM role allows that, even `roles/claude.viewer`, through `files.list` and `files.get`. The other adds files with `POST /v1/files` and removes them with `DELETE /v1/files/{file_id}`. That colleague needs `roles/claude.user` or `roles/claude.admin`, the predefined roles that contain `files.create` and `files.delete`.